**Q: New spans showed up in our traces right after we updated Anthropic's Bedrock SDK for TypeScript. We never configured that. Where do they come from, and how do we turn them off?**

They come from native OpenTelemetry tracing, which version 0.35.0 (2026-10-14) of `@anthropic-ai/bedrock-sdk` added. If your app registers a global tracer provider, the SDK creates spans with it after the upgrade, and those spans are exported with the rest of your traces. Requests also get trace context headers from the global propagator.

There are two ways to disable it. Either pass `openTelemetry: false` to the client, or set this environment variable:

```
ANTHROPIC_OPEN_TELEMETRY=false
```